Four model references in Anthropic's long-horizon coding agent demo did not all agree. A `claude-opus-4-5` ID sat in `docker-compose.yml`. A `claude-sonnet-4-5` ID with a `:0` version suffix sat in `src/config.py`, differing from the Opus default in both model and format. Only two locations matched: `bedrock_entrypoint.py`'s fallback and `DEFAULT_MODEL` in the `Makefile`, each set to `us.anthropic.claude-opus-4-6-v1`. The mismatch was recorded in LEARNINGS.md of the archived riv2025-long-horizon-coding-agent-demo repository.